If Claude Code tells you that a plugin synced from claude.ai `is required by your organization and can't be disabled here`, the fix lies in claude.ai rather than in Claude Code. The person to contact is an Owner of your claude.ai organization. Ask them to change whether the plugin is required, which they do on the plugins page under **Organization settings** (https://claude.ai/admin-settings/skills?tab=inventory).